**How a command can still touch the main checkout**

A `cp` or a shell redirect that writes into your main checkout can succeed even though the Claude Code session is isolated in its own git worktree. So can a git call hidden inside a script, or one whose path is computed during execution, since the command's text doesn't show Claude Code where git will run. Those commands remain governed by your permissions and sandboxing settings. Cases like these show that Claude Code's worktree isolation checks are not a complete barrier.